**Questions from a new operator of self-hosted Claude Managed Agents on Docker Compose**

**How does a team get the self-hosted server at all?**
Access is by request, and the request goes to the team's Anthropic account team. If you are a member of a Claude Console organization that has been granted access, sign in to the Console and switch to that organization.

**I set a credential in `.env`, and the server doesn't see it. Why?**
Two causes are likely. The container is handed only the variables listed under `environment:` for the `cma-server` service in `docker-compose.yml`, so the name must be added there as well. Also, restarting doesn't reload `.env`. Apply the change with:

```bash
docker compose up -d
```

**My credential is a file, not a string. What changes?**
Store it in the same directory as `docker-compose.yml`, and mount it through the `x-server-mounts` list in that file with a line like this one:

```yaml
- ./gcp-key.json:/etc/cma-server/gcp-key.json:ro
```

Refer to it by the container-side path that comes after the first colon, here `/etc/cma-server/gcp-key.json`. That path goes in `.env` as the variable's value, or in the setting that names the file.

**A credential worked before we upgraded and is missing now. What happened?**
Upgrading brings a new `docker-compose.yml` in place of the old one, without the names you added under `environment:` or the lines you added under `x-server-mounts`. Make the same edits in the new release's file. On later upgrades, make them before you start the new stack.